List Agent Versions is a beta endpoint of the Claude API for Managed Agents. A `GET` request to it lists the versions of a single agent, and the agent is identified by its ID in the URL path:

```
GET /v1/agents/{agent_id}/versions
```

Each call covers one agent only, the one whose ID replaces `{agent_id}`. The example requests for the endpoint send the beta header `anthropic-beta: managed-agents-2026-04-01`.